Claude Tag's Bundle gathers several kinds of access under a single name. Connectors, repositories, plugins, credentials and domains are examples of what it can hold, and it can optionally include instructions for Claude. Attaching it to a Slack channel or a Slack workspace lets Claude work with a team's tools in that place. Every such attachment is known as a Bundle target. The Claude Tag API, which handles these attachments, is in beta and is available to Claude Enterprise organizations only.